**Q: What's a subagent in Claude Code?**

It is an isolated Claude instance with its own context window. When Claude spawns one, the subagent works independently to read files, explore code or make changes. Once the task is complete, it passes only the relevant results back to the main conversation. Anthropic's April 7, 2026 guide to the feature suggests thinking of subagents as "the browser tabs of a Claude Code session: a place to chase a tangent without losing the main thread."